**Q: I tried resuming a running Claude Code background session from my shell with a slash command as the prompt, and got "Your prompt was not sent to it". What did I do wrong?**

The leading slash is the cause. When you run `claude --resume <session>` with a prompt against a background session that is still running, Claude Code doesn't send a prompt that starts with `/` or `!`. It also holds back any prompt, whatever its first character, while the session is waiting on your answer to a question.

In both cases Claude Code doesn't open the session either. The message it prints includes `Your prompt was not sent to it` along with the reason, which tells you which case applied.